**Q: We enabled Claude Desktop's built-in browser in the Enterprise Admin Console and blocked some sites there. Does that carry over when we set `bootstrapEnabled` to `false` for an outage?**

Not automatically. With `bootstrapEnabled` set to `false`, Claude Desktop uses the settings in the device profile, so the temporary profile needs two additions.

First, set `builtinBrowserEnabled` to `true` to keep the browser on. Second, copy the console's **Browser site permissions** into the profile keys that restrict which sites Claude can open. If you turn the browser on and skip the second part, Claude can open sites that you block in the console.